**Default model fallback on the `anthropic` provider**

Model fallback, also called server-side fallback, means that a different Claude model may answer a request after a safety classifier declines it. A self-hosted Claude Managed Agents server using the `anthropic` inference provider asks for it by default, with one exception: agents that pin an inference region. You don't pick the substitute. Anthropic selects it, and it might be less capable than the model the agent names.